**Keeping MCP tools easy to test and maintain**

A team that wants its MCP tools to stay simple to update and test can write them as regular Python functions in place of JSON schemas maintained by hand. The information Claude needs for using each tool, such as its name, description and parameter descriptions, is declared alongside the function and turned into a complete schema automatically. The official MCP Python SDK provides this approach, and version 1 does so through decorated functions on a `FastMCP` server.